Services sometimes expose one action through more than one HTTP method or URL path, so a Claude Tag rule refusing just one route may leave another open. Such a rule has a second cost: Agent Proxy decrypts the host's remaining traffic, which breaks client certificates and certificate pinning in tools that rely on them. Both drawbacks belong to blocking part of a host. Where you can, write the Bundle's block entry to cover the entire host instead. Claude Enterprise organizations do this through the Claude Tag API, currently in beta.